**One cache key for several chats**

A support app stores history under a key that several chats share, so an assistant turn from chat A can be loaded into chat B. With Claude Sonnet 5.5 and later Sonnet models, which have preserved thinking, the Claude API recomputes the conversation record from the request and compares it with the record in each reasoning block's `signature`. Reasoning from chat A was signed against a different history. This is the sessions check of a preserved thinking audit: look for shared session keys and multiplexed users that let a `thinking` block cross conversations.